How does a company that doesn't use the beta Enterprise Frontier Safeguards (EFS) get to encrypt its Claude Platform data with its own key? It contacts its Anthropic account team, or it applies for Enterprise Data Controls. Companies going through EFS instead follow the "Get access" part of the EFS setup for Claude Platform. Either way, the organization needs this access before it can use what Anthropic calls customer-managed keys (CMEK).